`max_tokens` is an example of a stop reason that terminates Anthropic's example Python async tool loop for the Claude Messages API. That loop runs slow tools in the background, answering them first with `status: "running"`, and it has specific handling for responses that call tools or end the turn. A response that stops for any other reason has two effects: the loop ends, and the response is left out of `messages`.